**I'm new to administering Claude for our Team plan. Where on claude.ai do I add our company's plugin so members get it, and is there anything to set afterward?**

Go to **Organization settings > Plugins & skills** on claude.ai (https://claude.ai/admin-settings/skills?tab=inventory). The layout can differ: if your organization settings list **Policy** as its own page, use **Plugins** instead. There are two things to do there. First, add the Git repository that holds your plugin. Second, set an availability for each plugin, such as **Installed by default** or **Required**. This route is for Team and Enterprise plans, and it puts the plugin on members' claude.ai accounts, where chat, Cowork and Claude Code sessions that sync from the account can use it.